Ravi is a freelance operations consultant whose four clients each use a different sales system, and he wants to know whether Claude has something tailored to each one. The Windsor.ai for CRM plugin in the Claude marketplace has platform-specific skills for four customer relationship management (CRM) systems, all working through Windsor.ai.

For the client on GoHighLevel, `gohighlevel` analyzes CRM data such as contacts, opportunities, pipeline stages, deal value, appointments, campaigns and lead sources. The `hubspot` skill analyzes HubSpot CRM and marketing data. The other two go further in their descriptions: `pipedrive` is to "Analyze and update Pipedrive" and `salesforce` is to "Analyze and update Salesforce". Ravi can therefore expect analysis from all four skills, with updating stated for the Pipedrive and Salesforce ones.